During an outage, an incident-response bot on Claude Mythos 5.2 should gain a rollback tool once an on-call lead joins and lose it when the incident closes. Today the code edits the `tools` array each time, and the bot's diagnosis so far vanishes.

Under preserved thinking, Claude Mythos 5.2 signs each `thinking` block against the set of `tools` along with the system prompt and earlier messages, so a changed list breaks the match.

The Claude API supports tool changes mid-conversation: `tool_addition` brings the rollback tool in and `tool_removal` takes it away. Defining a tool inside a message is also possible, in beta as `inline-tools-2026-09-15`. That beta matters for two shapes, a same-name tool definition change and a connector that re-lists its tools. Without it they lack a natural append-only form; renaming and withdrawing the tool exists but is rarely worth it.